**If I tweak my MyChatBot agent's instructions via Claude, customers see the change right away with no review. True?**

That's mistaken. With the MyChatBot connector, you approve every change to your sales agent's instructions on a before/after card before a customer ever sees it, according to MyChatBot's listing in the Claude marketplace. You can also rehearse changes in a private test chat. If you wanted to adjust how the agent sells, for example, you could try the change in the test chat, compare old and new on the card, and then approve it.